**Q: The morning plant pulse page has a lockout line for one of our machines. So that means it's already locked out?**

No. In Claude for Manufacturing, the morning-plant-pulse skill treats a lockout line as an instruction, not a status. On the page and in any summary or message, it tells Claude to write "lock it out" and never "it is locked out" or "keep it locked out," unless a person or a record says that the machine is locked out. A line reading "lock it out" is telling someone to act and does not report the machine's state. Even when a person or a record confirms the lockout, the lockout lines stay on the page.